**Deciding whether a task concerns a skill or one of its versions**

Before picking an endpoint for skill management on Claude Platform, settle which object the task acts on. Work on skills as whole objects goes to paths starting at `/v1/skills`. Work on the versions belonging to a given skill goes to paths starting at `/v1/skills/{skill_id}/versions`. Whichever level applies, creating, listing, getting and deleting are all available: CreateSkill, ListSkills, GetSkill and DeleteSkill above, CreateVersion, ListVersions, GetVersion and DeleteVersion below. These two levels make up the Claude Skills API, which needs no beta header.